`system` can carry a request for progress updates, the notes that Claude writes between tool calls. In a Python call to the Claude Messages API, this prompt asks for one ahead of every call:

```python
system="Before each tool call, say what you found and what comes next."
```

The prompt is no guarantee. A supported model such as `claude-opus-5-5` can still skip an update, or write a short remark as a text block, and the app has to handle both cases. Seeing the updates also takes `thinking.display` set to `"updates"` and the `thinking-display-updates-2026-08-18` beta.